Three co-authors have been passing a long Model Context Protocol (MCP) proposal around by editing one GitHub issue body. They overwrite each other's paragraphs and struggle to see who changed what. One of them, a longtime Python programmer, remembers that proposals for that language are handled differently.

MCP took a similar route in SEP-1850, a process proposal created 2025-11-20 that is now Final and preserved as a historical record. It stores SEPs, MCP's proposals, as markdown files, mirroring processes such as Python Enhancement Proposals (PEPs). Files bring version control through Git, standard code review workflows, a clear history of every change, support for several contributors and natural integration with the specification repository.

The trio moves the text into `seps/0000-{slug}.md` in the specification repository and opens a pull request, where their edits are tracked and the discussion gathers in one thread.